**How can I check my AWS credentials before blaming my Claude code? Also, my AWS CLI is pretty old.**

Deal with the CLI first. Setup for Claude on Amazon Bedrock's `bedrock-runtime` endpoint calls for AWS CLI version `2.13.23` or newer, so upgrade if yours is older.

Then make sure credentials are in place. You can set them with the AWS configure command. Alternatively, open **Command line or programmatic access** in your AWS dashboard and follow the directions in the modal window that appears.

To verify that the credentials work, run:

```bash
aws sts get-caller-identity
```

Run this check before you install an SDK and send a request to Claude, so that credential trouble shows up separately from your application code.